**Where to find the steps for moving the Anthropic CLI to version 2**

A developer who wants to move an existing install of Anthropic's command-line interface up to version 2 should look in the Claude API docs for the upgrade steps. The `anthropics/anthropic-cli` repository, which holds the tool, does not spell out those steps in its own migration notes and points readers to the Claude API docs instead. The document to follow there is called the migration guide.